Would the changed agent still go by the same `name`? In Claude Managed Agents, that question decides between updating and creating. A code-review agent that gains a sharper prompt or one more tool is still the same agent, so it gets an update through `POST /v1/agents/{id}`. Turning it toward another purpose or persona, such as customer support, makes it a different agent, which is created fresh with `POST /v1/agents`.